**`budget_reached` is a pause**

The `budget_reached` stop reason marks a pause in a Claude Managed Agents session (beta header `managed-agents-2026-04-01`), not a failure. It appears when the session's spend cap is hit. The session sits in idle with its files, tool state and conversation intact, and its usage figures reflect everything spent up to that point. None of the earlier work has to be rerun.